**Claude Skills**

Claude Skills teach Claude specific workflows, tools, and processes. A skill works as a playbook: once it exists, Claude can reference it whenever a particular type of help is needed. Typical uses include generating reports in a company's format, cleaning and using data the way a person normally does, and pulling and analyzing CRM data according to that person's own method.